Turbine-maintenance threads at a wind-farm operator keep outgrowing what the server will load, and the affected sessions end. A pull request proposes a one-line fix for the self-hosted Claude Managed Agents server: a much larger byte count for the cap, with the container left as it is.

The reviewer should decline it. The cap is `limits.max_event_read_bytes`, the most bytes of one thread's events that the server reads into memory. Raising only that setting can make a server run out of memory.

Longer sessions come from a higher container memory limit instead. With the setting at its default of `0`, the read limit depends on that memory limit: 6 GiB gives 1 GiB, and 10 GiB gives 2 GiB. The memory limit is set on the `cma-server` service in `docker-compose.yml` for Docker Compose, or in `server.resources.limits.memory` for the Kubernetes chart.